**Decision guide: which `ant` command for provisioning and for watching a Managed Agent**

Two choices come up when you work with Claude Managed Agents (beta) from the `ant` CLI: how to create the agent, and how to interact with its sessions.

*Will the agent live in your repository?* Describe it in a file and sync it with `ant apply`, which records IDs in `claude-lock.json`. A later command can pull an ID from that file's `resources` object, whose keys are the file paths shown in the plan:

```sh
AGENT_ID=$(jq -r '.resources["./agents/summarizer.md"].id' claude-lock.json)
```

*Is it a one-off?* Skip `ant apply` and run `ant beta:agents create <<'YAML'`, passing the YAML body on stdin. Change the agent later with `ant beta:agents update --agent-id ... --version N`. Tracking the IDs is then your job. Note that `ant apply` cannot adopt an agent made this way: a file describing it would create a second agent.

*Is a person at the keyboard?* Use `ant beta:sessions connect <session-id>`. It attaches to a session that already exists, shows the transcript so far and follows new activity. From there you can message the agent, interrupt it, or rule on a tool call that is held for approval.

*Is a script in charge?* The `connect` command requires an interactive terminal, and `--web` is the only exception. Scripts use `ant beta:sessions:events stream` to read and `ant beta:sessions:events send` to write.

| Situation | Command |
|---|---|
| Version-controlled agent | `ant apply` |
| One-off agent | `ant beta:agents create` |
| Human supervising a session | `ant beta:sessions connect` |
| Script driving a session | `ant beta:sessions:events stream` / `send` |